Skill and plugin scanning, which checks skills and plugins for malicious content on Claude Enterprise plans, returns the same result when the same skill is uploaded again without changes. If you think a skill was blocked by mistake, edit it and upload it again. The edit needs to address what the scan flagged.